**Q: I'm building my first RAG setup for Claude on Google Cloud's Vertex AI. Does it really matter how I cut up my documents, or can I just split them any old way and move on?**

It matters a great deal. Text chunking, meaning the way you break documents into smaller pieces for retrieval, is one of the most critical steps in building a RAG (Retrieval Augmented Generation) pipeline. Retrieved chunks are inserted into the prompt as context, so the way you split documents directly affects the quality of the whole system. With a poor chunking strategy, irrelevant context can end up in your prompts, and the AI can then give completely wrong answers.